### Does the logo come before or after the text in a Claude button?

*I'm hand-writing the markup and want the order right. Also, is the HTML all I need?*

Logo first, words second. Both Claude Platform OAuth (beta) buttons, sign-in and Linked billing, follow one pattern: an `<a>` element with `class="claude-button"` and an `href`, holding the Claude logo as an inline `<svg>` and then the phrase.

```html
<a class="claude-button" href="/auth/claude">
  <svg xmlns="http://www.w3.org/2000/svg" viewBox="0 0 24 24" width="20" height="20" aria-hidden="true">
    <!-- the logo's <path>, copied in full from Anthropic's sample -->
  </svg>
  Continue with Claude
</a>
```

The HTML alone is incomplete, because it needs the Claude button CSS, a `<style>` block that goes in your page's `<head>`. Claude Platform OAuth is prerelease, can change during the beta, and might not be suitable for production use.